**Local vs. remote session endpoints: which, and do I need two keys?**

*Compliance API. We use Cowork, Claude Code, and Claude Tag.*

One key covers both: a Compliance Access Key with `read:compliance_user_data`.

- **Local session endpoints** return Cowork, Claude Code, and other sessions that users run on their own machines or in Claude add-ins, provided they're signed in with their Claude Enterprise account.
- **Remote session endpoints** return Cowork sessions running in the cloud, Claude Tag sessions started in Slack, and sessions in the new projects experience.

Cowork can therefore land in either family, depending on where it ran. Claude Code cloud sessions come back from neither family, unless they belong to a project in the new projects experience. Coverage of Claude Tag and the new projects experience is in beta.